While sorting leftover eval failures for a Claude-powered chess commentary app, a developer is left with a group of endgame cases that resist labeling. The model had the needed facts and used them, the grading is fair, nothing errored, and the cases fail the same way on every run.

The hill-climbing guide in the `claude-api` skill defines five root-cause buckets for a stalled improve-and-rerun loop: artifact gap, grader disagreement, harness / infra, structural and variance. It also covers failures that match none of them. Such a failure is itself a signal that the artifact being tuned, for example the prompt, may not be the bottleneck for that slice of cases.

Calling the endgame cases an artifact gap just to file them somewhere would send them into another content round. The better step is to offer a change of target instead of forcing a bucket.